**`async for` versus `await` on a list call (`AsyncAnthropic`, Python)**

`async for` is the auto-pagination syntax for `AsyncAnthropic`, the asynchronous client in the Anthropic Python SDK. It walks through the items on all pages of a Claude API list method.

```python
import asyncio
from anthropic import AsyncAnthropic

client = AsyncAnthropic()


async def main() -> None:
    all_batches = []
    async for batch in client.messages.batches.list(limit=20):
        all_batches.append(batch)
    print(all_batches)


asyncio.run(main())
```

`await` on the same call does something different. `first_page = await client.messages.batches.list(limit=20)` returns one page object and does not iterate across pages.